**Q: If our authorization server starts sending this new issuer value in its OAuth responses for MCP, does the response format change in a breaking way?**

No. SEP-2468, "Recommend Issuer (iss) Parameter in MCP Auth Responses," describes `iss` as additive on the wire. This Final, Standards Track proposal for the Model Context Protocol (MCP) was created on 2026-03-25. The parameter identifies the authorization server that produced a response, and it is sent in addition to existing fields such as `code`, which stay as they are. Under the proposal, a server that sends `iss` must also set `authorization_response_iss_parameter_supported: true` in its metadata. Once it does, hosts that don't pass `iss` to their MCP SDK will see flows rejected. The SEP records the design as accepted, and the current MCP specification holds the authoritative requirements.